Mid-conversation system messages are `role: "system"` entries placed inside the `messages[]` array of a Claude API request, used for operator instructions that arrive during a conversation. They are not available on Claude Sonnet 5. On that model, use the top-level `system` parameter instead. Claude Sonnet 5.5 and Claude Sonnet 5.6 do support the feature, so the exact version matters.